Running the Anthropic Computer Use Demo for development requires a Docker image, and two are accepted at the end of the `docker run` command. One is `ghcr.io/anthropics/anthropic-quickstarts:computer-use-demo-latest`, which needs no manual build. The other is `computer-use-demo:local`, which the developer builds by hand in the `computer-use-demo` project of anthropics/claude-quickstarts. Since either image works, building is optional. Developers who want the locally built image create it with this command:

```bash
docker build . -t computer-use-demo:local
```